**The `if planning_match and not planning_text:` condition**

`if planning_match and not planning_text:` guards the step that saves Claude's plan in the Python parsing code of the Claude Cookbook recipe "Generate synthetic test data for your prompt template", which uses `claude-sonnet-5-5` on the Claude API. `planning_match` holds any `<planning>` block found in the response, and `planning_text` holds the stored plan. Saving happens only when a block was found and nothing is stored yet. An existing plan, including one edited by hand, is therefore left alone and stays the same for later test cases.

```python
planning_match = re.search(r"<planning>(.*?)</planning>", result, re.DOTALL)
if planning_match and not planning_text:
    planning_text = "<planning>\n" + planning_match.group(1).strip() + "\n</planning>"
```